**How to upload a file to the Claude API**

To get a file into the Claude API, a client sends a `POST` request to `/v1/files`. The method matters here, because a `GET` request to that same path lists files instead of uploading one.

```http
POST /v1/files
```

This request belongs to the Files API, which is in beta, and the API reference calls the operation Upload File.